**Design note: recording MCP tunnel versions in an infrastructure inventory**

This note proposes an inventory format for MCP (Model Context Protocol) tunnels in Claude Enterprise. The goal is to let any engineer tell a research preview install from a current one, because the migration steps depend on what a tunnel runs now, and the wrong steps can cut it off.

*Field 1: proxy image.* This is the most useful field, since the name changes with the version. Chart 2, the Helm chart of the research preview, runs a proxy image called `mcp-proxy`. In the current release the proxy image is `tunnel-gateway`.

*Field 2: client image.* A current release ships `tunnel-client` alongside `tunnel-gateway`, for two images in total. Chart 2 never had a tunnel client image, so the row for such an install should read "none" and should not be flagged as missing data.

*Field 3: chart and install name.* Chart 2 is named `mcp-tunnel`. We record the chart name and the install name separately, because `mcp-tunnel` is also the default install name in current Helm commands. An install called `mcp-tunnel` therefore proves nothing about its version.

*Field 4: admin page state.* We copy what the tunnel's page shows in **Organization settings > Tunnels**. The banner "This is a beta tunnel" means Helm chart 2 (or earlier) or the research preview's Docker Compose file. That tunnel can't be upgraded in place and has to be replaced.

*Fields 5 and 6: network and configuration.* These stay apart because they answer different questions. The network field holds what the tunnel's network requirements cover: hostnames, ports, and forward proxy settings. The configuration field holds the tunnel's proxy settings and its Helm chart values.